**TypeScript or Ruby: is there a class to import for Claude's bash tool?**

*I saw builder classes in a Java example and can't tell what the equivalent is for my Node and Ruby services.*

No class is needed in those languages. With the Claude API, Python, TypeScript, Ruby and cURL all declare the bash tool as a plain object with two fields:

```json
{"type": "bash_20250124", "name": "bash"}
```

Put that object in the request's `tools` list exactly as written. Leave out `input_schema`, because the bash tool is Anthropic-defined and its schema is built into the model. Declaring the tool executes nothing: Claude returns a `tool_use` block, your service runs the command, and you reply with a `tool_result`. Treat each command as untrusted model output and run it in an isolated environment.